**Q: New to Workload Identity Federation on Claude Platform. When I create a federation rule, do I have to tie it to a workspace? And who gets billed?**

Creating a rule requires one of two settings. You can name a single workspace with `workspace_id`, a `wrkspc_...` ID, or you can set the boolean `applies_to_all_workspaces` to `true`, which enables the rule in every workspace in your organization.

The workspace named in `workspace_id` is the one whose quota, billing and rate limits apply to the access tokens minted under that rule. Two conditions apply to it. The workspace has to belong to the same organization, and the service account that the rule targets has to be a member of it, so check that membership before creating the rule.